Among Claude Platform's free levers, meaning those that reduce spend without reducing quality, the Batch API holds second place for unattended agent work. Prompt caching alone is larger. Batching gives 50% off every token for results delivered within 24 hours, which suits agent jobs that run with no person watching. Evaluation runs qualify, as do backfills and scheduled jobs, for example an issue-triage agent run on a recurring basis.